A forward proxy that requires credentials calls for a choice when you deploy a Claude Enterprise MCP tunnel with Helm. Prefer a rule that allows the tunnel stack through with no credentials at all. Anything written into the proxy's address is saved in the pod spec and in the Helm history, so credentials must stay out of the `HTTPS_PROXY` value.